The **Role mapping** tab of an agent's Keycloak user lists only the roles for that agent's scopes, although the `default-roles-` role that Keycloak adds may remain. Every agent and subagent of a self-hosted Claude Managed Agents deployment has such a user, with no group, because Keycloak doesn't check `agent_id`. Users are added for all existing agents, then for each new one after the operator has set up their server. Until that setup is done, the deployment can refuse to save an agent that names the MCP server.